Data retention and customer-held keys are linked on Claude Platform. A team that attaches a key from its own cloud to a workspace, so that Anthropic encrypts certain data at rest with it, commits that workspace to retaining data. The requirement is stated for Claude Platform workspaces that have a key, and it belongs to the feature named customer-managed encryption keys (CMEK).